Some Claude models can't run with thinking turned off, and asking them to do so returns a 400 error; Claude Sonnet 5.5 is one. Others accept the request, including models that don't support thinking at all, though an effort level not allowed with thinking off can still cause a rejection. The request setting involved is:

```
thinking: {type: "disabled"}
```

To find out ahead of time, look up `thinking.types.disabled.supported` for the model in the Models API.